An expense-report tool calls the Claude API and gives Claude a function that reads receipts. The function returns the receipt totals followed by the developer's note: "Now sort these by category and submit the report." Claude flags the note as possible prompt injection, which is third-party text posing as a command, and the report is never submitted.

Separating data from instructions addresses this. The `tool_result` block, which returns the function's output to Claude, should contain just the data, in this case the receipt totals. The note about sorting and submitting moves out of it, and one place to send it is a `user` turn after the `tool_result` block.

The reason is that Claude is trained to treat instructions inside tool results as potentially untrusted third-party content. On supported models, a mid-conversation system message is a second place where the note can go.